A woman who runs a small online ceramics shop spends her mornings checking on parcels and handling return requests. She keeps this data in AfterShip and wants to ask about it in plain language instead of working through it by hand.

AfterShip Post-Purchase, a plugin listed in the Claude marketplace, is built for this kind of work. Its tagline is "Track shipments and returns with AfterShip context." The plugin connects a user's AfterShip data to Claude so that shipment and returns operations can be handled through conversation. She would add it from its marketplace page with the Add to Claude button, connect her AfterShip data, and then chat with Claude about her shipments and returns. According to the listing, this makes shipment and returns operations "as easy as having a conversation."